An uncapped Managed Agents session in the beta Claude API can be recognized by a null in its `budget` field, which otherwise carries the enforced spend ceiling. A session that was never archived likewise shows null, this time in `archived_at`, while an archived one shows when the archiving happened. To see if the agent can continue working and answer messages while tool calls are still in progress, check the session object's `async_tools` field.